"Why break compatibility over a feature we never managed to ship?" a staff architect asks in a design review. Her team runs remote servers and long ago shelved a plan to let tools ask users follow-up questions, because keeping connections open and tracking waiting calls was too much to operate.

Her team's experience matches the reasoning in Model Context Protocol (MCP) proposal SEP-2322, "Multi Round-Trip Requests" (created 2026-02-03, status Final). The proposal called its breaking changes necessary because adoption of server-initiated request features like Elicitation, Sampling and ListRoots was very low or blocked for many remote MCP servers and server-hosted clients. The stated cause was the operational complexity of supporting SSE streams and server-side state. Multi Round-Trip Requests reduces dependence on SSE streams and needs no shared storage, so the shelved plan deserves a fresh look against the current MCP specification.